**Checking whether a tool-switching snippet is current**

A snippet found in an old project claims to add or remove Claude's tools between turns. Two details show whether it predates the present beta: the header and the block shapes, since the versions of both that shipped in earlier previews are deprecated. Current code surfaces a tool like this:

```python
{"role": "system", "content": [
    {"type": "tool_addition", "tool": {"type": "tool_reference", "name": "get_forecast"}},
]}
```

It withdraws one with a `tool_removal` block, and the request carries either `inline-tools-2026-09-15` or `mid-conversation-tool-changes-2026-07-01` as its beta header.